**Choosing how a school-timetable chat gets shortened**

A school's scheduling assistant on the Claude Messages API hands timetable optimization to a solver that runs for minutes. It uses async tools, so the call keeps running and its outcome arrives afterwards as a late result. Planning chats grow long, and the developer wants older turns summarized.

The platform has two kinds of compaction, and only one fits. Compaction at a token threshold, the `compact_20260112` edit, is supported with async tools. Compaction on demand, the `compaction` parameter, is not available: once `messages` holds a running result or a late result, a request that sets `compaction` returns a 400 error. Waiting for the solver to finish doesn't help, because the error occurs even after every call has ended. The names look alike, but the edit isn't the parameter, so the developer uses `compact_20260112` and leaves `compaction` unset.